An engineer's deploy script sends the finance team's instruction folder to Claude and exits silently. A colleague then asks which identifier to put in requests and whether the upload went through at all, and the logs say nothing.

The object returned by `client.skills.create` in the Anthropic Python SDK answers both questions. That call uploads a custom skill, a package that teaches Claude your organization's workflows. The Claude Cookbook custom skills tutorial (October 15, 2025) saves the returned skill ID for later Messages requests and prints `latest_version_id` as the version. For its financial example it prints `created_at` too.

```python
import os
from anthropic import Anthropic
from anthropic.lib import files_from_dir

client = Anthropic(api_key=os.getenv("ANTHROPIC_API_KEY"))

skill = client.skills.create(
    display_name="Financial Ratio Analyzer",
    files=files_from_dir("custom_skills/analyzing-financial-statements"),
)
financial_skill_id = skill.id
print(f"Skill ID: {financial_skill_id}")
print(f"Version: {skill.latest_version_id}")
print(f"Created: {skill.created_at}")
```

The saved ID later goes into the `skill_id` field of the `container` parameter of `client.beta.messages.create`. The upload call itself is generally available in SDK 2.x and takes no beta header.